Granting Anthropic access to an AWS KMS key means writing one specific principal into the key policy. The value must come from Anthropic's published documentation for Claude customer-managed encryption keys (CMEK), and an ARN passed along in an email or a chat is never to be used. The published principal is an IAM role in AWS account `915198916910`, with the ARN `arn:aws:iam::915198916910:role/anthropic-cmek-client-us`.